A game developer named Tobias has written a single paragraph of instructions that he wants to reuse in Claude Code as a slash command. Other people's files have a block of settings at the top, and he wonders whether his will fail without one.

It will not. That block is YAML frontmatter, optional metadata placed between two `---` lines at the start of the Markdown file, before the command prompt. Every field in it is optional, and commands work without any frontmatter, according to the frontmatter reference in the plugin-dev plugin. When Tobias later wants more control, he can add fields in this shape:

```markdown
---
description: Brief description
allowed-tools: Read, Write
model: sonnet
argument-hint: [arg1] [arg2]
---

Command prompt content here...
```

He can include any subset of these fields, or none.